**Case study: consolidating a three-stage pipeline on Claude Opus 5.6**

An invoice pipeline on the Messages API used three models. Claude Sonnet 5 extracted fields, Claude Sonnet 5.5 looked up vendors with tools, and Claude Opus 4.7 handled exceptions. The owners asked what it would take to run all three stages on Claude Opus 5.6.

**Extraction (Claude Sonnet 5).** This stage forced a tool call through `tool_choice` on every request. Claude Opus 5.6 doesn't allow that: the permitted types are `auto`, which is the default, and `none`. The request for the tool had to move into the prompt.

**Vendor lookup (Claude Sonnet 5.5).** Requests here used the `between_tools` thinking type, which Claude Opus 5.6 rejects, so the setting had to go. The move also brought the data retention requirement of Claude Opus 5.6, which the owners added to their checks.

**Exceptions (Claude Opus 4.7).** One branch forced an escalation tool and needed the same rewrite as extraction. The loss of forced calls affects moves from Claude Opus 5 and 4.8 as well.

**Cost.** Prices pointed in opposite directions. Claude Opus 5.6 charges more for input and for output than Claude Sonnet 5, 5.5 and 5.6, so the first two stages would pay higher rates. It costs less per token than Claude Opus 4.7, as it does against Claude Opus 5, 4.8, 4.6, 4.5 and 4.1, and it is priced the same as Claude Opus 5.5. Against 4.6, 4.5 and 4.1, the same text can take more tokens.

The owners moved the exceptions stage first and deferred the two Sonnet stages until they had priced their volume.